Head office at a group of car dealerships handed a developer one top-level key and asked for a list of the Claude courses that salespeople at the northern branch signed up for. The path is typed correctly, yet the reply says that nothing was found.

The Admin API's endpoint for Claude Academy enrollments, `GET /v1/organizations/academy/enrollments`, returns a 404 when the key is for a parent organization. It needs a key created in claude.ai in the organization whose enrollments are wanted, which here is the northern branch's own organization.

A second cause produces exactly the same 404: the organization has HIPAA readiness enabled. In that case the endpoint isn't available and a different key won't solve it. Because the two responses can't be told apart, the developer should confirm both where the key was created and whether HIPAA readiness is on.